Every request from a board game rules helper opens with the same instructions and the same rulebook, followed by a player's question that changes each time. The developer wants the repeated opening reused and needs to know where to draw the line. Prompt caching in the Claude Messages API fits this layout. The unchanging opening is the stable prefix, and the `cache_control` marker goes on its last block.

```json
{
  "model": "claude-opus-5-6",
  "max_tokens": 16000,
  "system": [
    {"type": "text", "text": "<instructions...>"},
    {"type": "text", "text": "<full rulebook...>", "cache_control": {"type": "ephemeral"}}
  ],
  "messages": [{"role": "user", "content": "Can I trade on my first turn?"}]
}
```

In this raw HTTP body, the rulebook block closes the stable part, so it carries the marker. The player's question follows the marked block because it differs between requests.